**What GitHub permissions do I need on a repo to add it to Claude Code Review? Is read enough?**

Read access isn't enough. To add a repository to Code Review, you need write access to it, and that access has to come from the GitHub account you connected to Claude. The requirement applies to each repository separately, so if you select five repositories in the Add a repository dialog, the connected account needs write access to all five. If you use more than one GitHub account, check the permissions of the one you authorized for Claude, since that is the account that counts.